**Identifying a 403 when listing tunnels**

When a request to list an organization's MCP tunnels through the Anthropic Admin API fails with HTTP status 403, the place to look for a specific code is `error.details.error_code` in the response body. The List Tunnels endpoint, `GET /v1/organizations/tunnels`, has one such code, `sandbox_egress_restricted`. Error handling should also allow for the Claude API's general HTTP errors, which any method can return. Because this beta endpoint is deprecated and goes away after a migration window, new integrations should use `/v1/tunnels`.